**Q: I just inherited our company's Klaviyo account and honestly have no idea what to fix first. Is there something for Claude that can review it and tell me where to start?**

The `klaviyo-account-audit` skill is meant for that. It is one of the 12 skills in Klaviyo Skills – Automations.app, a plugin listed in the Claude plugin marketplace. Per the plugin's listing, the skill audits a Klaviyo account using two kinds of input: sanitized settings and aggregate reports. It then prioritizes fixes in four areas, which are flows, consent, deliverability, and reporting. That prioritization is the part that addresses your question about where to begin.